A repository administrator sees several new local commits from the Medicaid manual collection job but nothing on the remote yet, and wonders whether the push failed. In the fraud-detection skill of Anthropic's healthcare plugin (GitHub repository anthropics/healthcare), this is the expected pattern. The loop instructions in `state-policy/CRAWL.md` tell Claude to commit `<state>.json` and `STATES.md` at the end of each tick, one state per tick, with this message:

```
state-policy: add <ST> scraper config
```

Here `<ST>` stands for the state. Pushing happens less often: the instructions say not to push every tick, but to push every ~5 states or when stopping the loop.